**Domain-restricted sharing or VPC Service Controls: who to call before EFS setup**

Domain-restricted sharing is one of two Google Cloud controls that can stop a platform from completing setup of Enterprise Frontier Safeguards (EFS, in beta) for Claude Models on Google Cloud (Google managed). VPC Service Controls is the other. Using just one of them is reason enough to speak with the Anthropic account team before starting. Additional help is available from the platform's Google Cloud account team.